**Q: Finance wants our Claude Fable 5 bill down, but surely `medium` or `low` effort means worse results than we got from our previous model at its top setting?**

That assumption often doesn't hold. Effort is the setting that balances intelligence, latency and cost, and Claude Fable 5 still performs well at its lower levels. Those lower settings often exceed what prior models achieved at `xhigh`. The word "often" matters: the advantage is common, but it is not promised for every task. For routine work, `medium` or `low` is the recommended range on Claude Fable 5, while `high` remains the default for most tasks and `xhigh` stays available for the most capability-sensitive workloads.